**Q: My Max subscription is billed through Claude for iOS. Walk me through claiming the API credits.**

Plans bought through Claude for iOS or Claude for Android are eligible, but the claim happens on claude.ai in a web browser.

1. Open **Settings > Billing**, which is the path for Max and Ultra. On a Team plan, the path is **Organization settings > Billing**.
2. In the **API credits** section, select the Claude Console organization that should receive the credits.
3. Link it. Linking is how you accept the program terms.

Pick the organization you intend to build in, because you can't change the link yourself afterward and would have to contact support.